# Questions and answers about CI checks with the MCP Inspector CLI

**How can I see how a tool behaves under concurrent traffic?**
Add `--load` to the run. The MCP Inspector CLI then issues repeated, concurrent calls to one tool, or to a weighted mix of tools, resources and prompts, and its output is a latency and error-rate summary instead of a result. This command holds 20 calls in flight for 30 seconds and fails the job if p99 (99th-percentile latency) is above 250 ms. `<server>` is a placeholder for a stdio command, a URL or a server named in a config file.

```bash
mcp-inspector --cli <server> --method tools/call --tool-name search \
  --tool-arg query=mcp --load --load-concurrency 20 --load-duration 30 --load-max-p99 250
```

**What do exit codes `2` and `6` tell me?**
Code `2` comes from the `--app-info` probe and means the tool has no MCP App. Code `6` comes from `--strict` and means a tool schema has a portability problem of error severity.

**My job exited `3`. Is it always a missing token?**
No. Exit `3` covers any case where authentication failed or is required, and the `code` in the JSON line on stderr narrows it down. `auth_required` marks a 401/403 or an SDK authorization error, and `oauth_error` marks an error from the authorization server, such as `invalid_grant` or a declined consent. The others are `oauth_timeout` (no OAuth callback before the deadline), `step_up_declined` (a declined step-up) and `insufficient_scope` (required scopes still missing after re-authorization).

**Does a warning from `server-card/check` break the build?**
It doesn't. That method checks how a Server Card, the JSON description of a remote server, is hosted. Only a failing check, such as missing CORS headers, a schema error or an unreachable card, produces exit `15` with `server_card_check_failed`. The report is printed before the exit.